**What is a "beta header" for?**

*New to Claude Platform here. I keep running into `managed-agents-2026-04-01` while reading about agent webhooks. What does a string like that actually do?*

It's a beta header. On Claude Platform, beta headers let you access experimental features and new model capabilities before they become part of the standard API. The value you found, `managed-agents-2026-04-01`, belongs to Claude Managed Agents, and it is the required beta header for that product's webhooks feature, which notifies your server when major events occur so that you don't have to poll. Webhooks are in beta on every model, on the Claude API and on Claude Platform on AWS.